The manager of an auto repair shop has picked a mechanic to hire and wants the offer letter to go out through DocuSign. He knows the candidate as "Dani" and has the email address on a paper application somewhere in the office. At what point will he need it?

Under the job-post-builder skill in Anthropic's small-business plugin, he needs it before the browser opens. The skill runs in numbered phases, and Phase 6 is the DocuSign flow in Chrome. Its reference file `gotchas.md` tells Claude that if the user chose DocuSign delivery in Phase 1, it should collect the candidate's full name and email address before Phase 6 begins, either in Phase 1 or at the end of Phase 5. Claude is never to enter the browser flow without both fields.

The stated reason is that interrupting an open browser session to collect missing data disrupts the automation state and confuses the user.